# What a file rewind covers in the Claude Agent SDK

File checkpointing in the Claude Agent SDK backs up files before Claude modifies them through the Write, Edit, or NotebookEdit tools. Each prompt that starts a turn is a checkpoint, and calling `rewind_files()` in Python or `rewindFiles()` in TypeScript with that user message's UUID returns the tracked files to their state at that point. Five boundaries define what a rewind can reach.

**Bash commands.** A change made by a shell command, such as `sed -i`, survives the rewind. The exception is a file that the main conversation had already edited with a tool such as Write or Edit. In that file, the Bash change is undone too.

**Subagents.** Edits that a subagent applies aren't tracked. One case is treated differently: a skill with `context: fork` running in the foreground does have its edits tracked. For other subagent edits, a rewind reverts them only where the main conversation had already edited the same file, and git is the way to revert the rest.

**Sessions.** A checkpoint belongs to the session that created it. A later rewind therefore resumes that session by its ID.

**Directories.** Checkpointing deals in file content. If the agent created, moved, or deleted a directory, rewinding leaves that operation in place.

**Location.** Only local files are tracked. Files on a remote host or a network location have no checkpoints to restore.